`references/social_studies.md` is a file inside the `k12-lesson-differentiation` skill in Anthropic's GitHub repository anthropics/k12-teacher-skills. Its full path is `plugin/skills/k12-lesson-differentiation/references/social_studies.md`. Titled "Social Studies — differentiation pedagogy", it is loaded by the skill when the subject of the lesson is social studies. The skill itself adapts an existing lesson into tiered versions for students below, at and above proficiency level.